**Q: How do I get zero data retention on the Claude API? First time dealing with this and I don't know where to start.**

Start with the Anthropic sales team. For the Claude API (`api.anthropic.com`), you request zero data retention (ZDR) by contacting sales at https://claude.com/contact-sales.

ZDR is enabled per organization, so be clear about which organization the request is for. Any organization you create later under the same account needs it enabled separately by your account team.

The route can differ on other platforms. On Claude Platform on AWS, for example, you contact your Anthropic account representative to enable ZDR. On Amazon Bedrock, the cloud provider is the data processor, and its own policies describe the equivalent controls.